**Q: Apart from the MCP connection, what does the Ankra plugin for Claude actually add?**

A: It adds two things: agent skills and slash commands. The skills in the Ankra plugin cover clusters, stacks and Helm addons, GitOps, CI/CD, secrets, observability, security and troubleshooting. The slash commands handle specific jobs, among them standing up a cluster (`/ankra-new-cluster`), shipping a service (`/ankra-ship-service`) and triaging a failure (`/ankra-triage`). Both come in addition to the plugin's connection to the hosted Ankra MCP server, and all of it serves building, shipping and operating Kubernetes with Ankra.